Miguel Rios Berrios, the CTO of Parcha, described how the company's compliance tools for banks and fintechs relate to Claude. In Anthropic's customer case study he said: "Our bank-grade compliant tools are built and certified using Claude models, passing some of the most challenging model governance evaluations in the industry." He made the remark in explaining why Parcha selected the Claude Agent SDK.